**Q: I always pass `GITHUB_TOKEN` to actions, since that's standard practice. But our tests never run on the commits Claude pushes. Coincidence?**

That habit is a known cause. GitHub doesn't trigger workflows for commits made with the default `GITHUB_TOKEN`. When the Claude Code GitHub Action is given this line, Claude's commits are made with that token and your CI doesn't start on them:

```yaml
github_token: ${{ secrets.GITHUB_TOKEN }}
```

You have two fixes. One is to delete the line from the `anthropics/claude-code-action` step, because without the `github_token` input the action authenticates as the Claude GitHub App. Alternatively, keep the input and supply a custom app token in place of the default one.